**Q: I assumed the Claude Team plan for scientists was really aimed at life-science labs. Is there nothing for astronomers or materials people?**

There is. Anthropic's listed uses for the Claude Team plan for scientists include both fields. The astronomy example is a map of the full sky in ultraviolet, built by combining and calibrating observations from different space telescopes, with statistical techniques filling in regions where data is missing. The materials example is discovery and prediction in three steps: working backward from target properties to candidate structures, validating those structures with first-principles simulations, and screening for the ones that can be synthesized.